Questions such as how much of a budget has been spent, what a space is currently worth, who owes whom on shared expenses, or which payments are still queued for a human signature can be answered from data that the Orla connector lets Claude read. Orla's listing adds accounts and balances on every rail, dated transactions with payees, and categories. The rule that Orla gives for this bookkeeping connector is that it sees whatever the connected user is able to read.